**Q: A member sent me a screenshot saying "This tool is not enabled for your role." So the problem is their custom role?**

Not necessarily, despite the wording. On Claude Enterprise plans, the message is identical whether the limit on a connector tool comes from the organization-wide tool policy, a custom role grant, or both, so members can't tell which layer restricted it. To find the cause, look up the tool's policy under Organization settings > Connectors and compare it with the grants on the Connectors tab of each custom role the member has. The most permissive role grant counts for the member, and the stricter of that grant and the organization-wide policy is what takes effect.